Model calls from a self-hosted Claude Managed Agents server will use a base URL, API key, or auth token from your terminal if those variables are set when you run Docker Compose, because Compose hands the values to the server. To prevent that during an upgrade, prepare the terminal that you use for Compose commands by running `unset ANTHROPIC_BASE_URL ANTHROPIC_API_KEY ANTHROPIC_AUTH_TOKEN`.